William Bondurant, CTO of RAINN (the Rape, Abuse & Incest National Network), gave nonprofit leaders adopting AI a second piece of advice: take encryption and confidentiality requirements seriously when picking platforms. The technology, he said, has to be aligned with the mission. For RAINN, that meant choosing platforms where privacy is end-to-end. He warned, "If you skip that step, the rest of what you build doesn't matter."